Tying a part estimate to its inquiry in the claude-for-manufacturing plugin takes a reference and a line number. The reference, `inquiry_ref`, is the intake form's `rfq_reference` unless the customer supplied none, in which case the inquiry's own reference is used. Each intake form line gets one estimate, identified by `line_no`. A new part may lack a number, so `part_number` / `part_number_verbatim` can be null. Both `inquiry_ref` and `line_no` are required, as are `contract_version`, `site`, `geometry_path` and `drawing_revision_priced_to`, and all of these fields sit in the geometry estimate's header.